Documents that mix text with raster images, and raster pages that come after page 1, may go unrecognized when a PDF is read with a broad text read. The Claude marketplace listing for PDF Tools states this caveat next to a fallback. When a selected extraction turns up no text at all, a rendered image of the first page comes back if available. The tool with that fallback is `read_pdf_content`.